An asset commissioned two months into a twelve-month window has data for only part of the period, so its totals make it look better than it is. The remedy is to state the window, verify that each asset's data spans the whole of it, and report actual coverage in place of the apparent total. Claude receives this instruction from the Claude for Manufacturing plugin, in the batch mode of its breakdown-diagnosis skill that produces the bad actor ranking of assets.